At a payroll software company, a customer success manager keeps hearing from people who finished setup weeks ago and still get reminders to finish it. Two per-email elements in the email-sequence skill deal with who gets what and when. The skill belongs to the Marketing plugin in Anthropic's knowledge-work-plugins repository. Segment/condition notes state who receives an email and who skips it, including behavioral or attribute-based conditions; the skill's example is "only send to users who have not completed setup", which is the rule he is missing. Timing is stated in days after the trigger event or after the previous email. It also notes whether the schedule should adjust based on engagement, as in the skill's example "send sooner if they opened but did not click".